The Quick Diagnosis table in the scvi-tools troubleshooting guide, part of Anthropic's bio-research plugin, has rows for a NaN training loss and for import errors. A training loss of NaN (not a number) is listed as likely coming from bad data or the learning rate, and the quick fix is to check for cells or genes whose values are all zero. An import error is put down to missing dependencies, with this command as the fix:

```bash
pip install scvi-tools[all]
```